**Filing a ticket with our platform team for self-hosted Claude Managed Agents. They want the generic Kubernetes requirements and the GKE names for each.**

Ask for Kubernetes 1.30 or later, with three capabilities:

| Requirement | On Google Kubernetes Engine (GKE) |
|---|---|
| Agent Sandbox controller | Agent Sandbox add-on |
| Nodes that run gVisor | GKE Sandbox node pool |
| Network plugin that enforces NetworkPolicy | Dataplane V2 or Calico |

On GKE, the network row is a choice between two plugins, and either one satisfies it.

The right-hand column applies to GKE only. If the team offers another kind of cluster, the install steps for the two Helm charts stay the same, but the cluster prerequisites and a few chart values differ.